An empty or whitespace-only string never reaches the VoyageAI embedding API in the Claude and MongoDB RAG notebook from the Claude Cookbook (March 2024). Such input yields `[]` instead of a vector, along with the printed message "Attempted to get embedding for empty text." This guard is the opening step of the notebook's Python function `get_embedding`, which otherwise returns a `list[float]` from VoyageAI:

```python
def get_embedding(text: str) -> list[float]:
    if not text.strip():
        print("Attempted to get embedding for empty text.")
        return []
```